**The `multiagent` coordinator declaration**

`multiagent` is the field that makes a Claude Managed Agents agent a coordinator, the agent that delegates to a roster of others:

```
multiagent:{type:"coordinator", agents:[…]}
```

Roster entries take four forms. `{type:"agent",id}` uses the latest version at create time, `{type:"agent",id,version}` pins a version, `{type:"self"}` spawns copies, and `{type:"advisor", model:"<model id>"}` adds an advisor model. The roster is snapshotted whenever the coordinator is created or updated, so picking up newer sub-agent versions requires updating the coordinator.